Originals have to be uploaded as they are in a vintage poster auction tool, because its pipeline has no resizing step. Claude locates creases on 1075x1520 scans, and the developer needs positions on the full scan.

With the Claude API, the alternative to pre-resizing is rescaling what comes back. A standard-tier model (any other than Claude 4.7 and later) processes this scan at 924x1307. Clamp each value to that size, then scale it in Python:

```python
x = min(max(x, 0), resized_width)
y = min(max(y, 0), resized_height)
x_original = x * original_width / resized_width
y_original = y * original_height / resized_height
```

Claude also pads the image on the bottom and right to a multiple of 28, here 924x1316. That padded size is never the divisor: y is divided by 1307. The tool should not add padding of its own either. The resized size must come from the called model's limits, since the wrong tier silently shifts every coordinate.